# Self-test: certificates for a Claude Enterprise MCP tunnel on Kubernetes

These questions cover the Helm install of the tunnel stack in a namespace called `mcp-tunnel`. CA stands for certificate authority. "Your own CA" is the option in which you create the CA and supply it to the setup component.

**1. Which command comes before you create the setup token's Secret?**

`kubectl -n mcp-tunnel delete secret tunnel-setup --ignore-not-found`

**2. How does the setup token reach `kubectl`, and what shows that it worked?**

You paste it at a prompt that uses `read -rs TOKEN`. When the value isn't empty, it is piped in:

```bash
printf %s "$TOKEN" |
  kubectl -n mcp-tunnel create secret generic tunnel-setup \
    --from-file=setup-token=/dev/stdin
```

Success prints `secret/tunnel-setup created`.

**3. A CA from "Your own CA" expires in 60 days. Is the replacement on schedule?**

It is late. That CA is created with `-days 1825` and lasts 5 years, and the replacement is due while more than 90 days are left.

**4. A second cluster joins the tunnel. Can it use the first cluster's "Your own CA" files?**

Yes, on two conditions: the CA is active on the tunnel, and setup hasn't refused it. Take its `ca.crt` and `ca.key`, and leave out the steps that create a CA and add it to the tunnel.

**5. What happens to the `ca.key` copy used for that second cluster?**

Delete the working copy once the `tunnel-ca` Secret exists.

**6. The chart installed cleanly. Is the deployment ready by your organization's security standards?**

A clean install doesn't settle that. The steps give you a reference deployment, and adapting it to your security requirements is left to you.